Aggregate non-inferiority over multiple runs means that an eval's overall result, taken across several runs, is no worse than before. It is the test for an effort cut in a Claude cost-reduction search. The reason lies in how failures behaved at lowered effort on representative benchmark evals: they did not attach to fixed cases but moved from one run to the next, because "shallower thinking fails wherever the margin is thin." Per-case reads, which look at individual passes and failures, are never used for this decision.